Student outputs in Anthropic's legal-clinic plugin are the intended place for this header:

```
[AI-ASSISTED DRAFT — requires student analysis and attorney review]
```

A supervisor's practice-area guide is a different kind of document. It is configuration rather than student work product, and it lives beside CLAUDE.md in the plugin's config directory instead of a matter workspace. For that reason, the `/legal-clinic:build-guide` skill tells Claude to leave the header off anything it outputs.